Managed Agents on Claude Platform has the status "Not available" for citations, so the feature cannot be used there. Citations are the structured references that connect a claim in Claude's response to the passage of a supplied document that supports it. Only one API is listed as offering them: the Messages API, where the status is Available for all models. Selecting a different Claude model does not change the Managed Agents status.